**Q: When Claude Tag knocks on our authorization server's door, what does its token tell us about who's asking? And is the format based on anything public?**

A: The identity token that Claude presents in a Claude Tag authorization server connection names two things: your organization and the agent making the request. An agent here means Claude's identity in one Slack channel, so the token tells you which channel's Claude is asking as well as which organization it belongs to. With that information, your OAuth 2.0 authorization server decides whether to issue an access token for it. As for the format, the identity token is based on the Workload Authorization Grant draft specification, published at `https://datatracker.ietf.org/doc/draft-carleton-workload-authz-grant/`.